**Remote and cloud sessions in Claude Code 2.1.269**

Claude Code, Anthropic's agentic coding tool, is not confined to a local terminal. It also runs in cloud sessions, over Remote Control and in other headless sessions. Release 2.1.269 made four changes that bear on this kind of use.

The first is a new command for output styles. `/output-style [name]` lists the styles and switches between them, and it was built to work over Remote Control and in cloud and other headless sessions.

The second removed a cloud session from a review flow. Previously, `/ultrareview --post` started a second cloud session whose job was to post a comment on the pull request (PR). From 2.1.269 the command posts the PR comment directly when the findings arrive, then prints the link to that comment.

The third concerns naming. A skill synced from claude.ai into a cloud session is called `anthropic-skills:<name>` as of this release, which brings cloud sessions into line with Claude Desktop. Referring to the skill by its bare name continues to work as long as nothing else uses that name.

The fourth applies to Claude Code on the web. A message that is queued in a cloud session can be taken back before Claude reads it. The user removes it from the queue, or presses Esc or Up, and the text reappears in the message box. The web product also changed what Free-plan users see at claude.ai/code: the plans page with a path to upgrade, in place of a "Disabled by org admin" page that offered no way forward.